# Metering in Claude Managed Agents: the `session.usage` snapshot

Claude Managed Agents, in beta under the header `managed-agents-2026-04-01`, prices what a session consumes at public list rates. The running total is the session's list cost, and the `session.usage` event is how a session publishes that total together with the quantities behind it.

The event is cumulative, describing the whole session so far rather than the latest turn. Its contents are the token totals, `list_cost`, `active_seconds`, a `server_tool_use` group of request counts, and the session's `budget` if the session has one.

Two counters live under `server_tool_use`, and they behave differently. `web_search_requests` counts searches, each of which is priced into list cost at $10 USD per 1,000, so 40 searches add 40 cents. `web_fetch_requests` reads `0`, because fetches carry no per-request charge and the platform does not meter them. The zero is therefore no evidence of whether the agent fetched any pages.

`active_seconds` measures the running time on which the runtime charge of $0.08 USD per hour is based. A session can run several threads at once, and the session-level figure counts overlapping activity a single time. Two threads that work through the same 60 seconds contribute 60 seconds to the session, not 120.

Timing is fixed at one point in the life cycle. A session emits `session.usage` immediately before it goes idle, whatever the stop reason, and the event appears both on the session stream and in the events list. When a session hits its spend cap, the `session.status_idle` event whose `stop_reason` is `budget_reached` accordingly always has a usage snapshot directly in front of it.